**Overriding the model for a skill**

A Claude Code skill stored as `skills/<name>/SKILL.md` can override the model through its frontmatter, the YAML block at the top of the file. Values such as "haiku", "sonnet" or "opus" are the examples given by the example-command skill in the example-plugin of `anthropics/claude-plugins-official`. The field that takes such a value is called `model`. Although example-command describes this field, its own frontmatter does not set it.